**Q: I'm new to the Claude marketplace and came across something called Handsontable Skills. What does it actually cover?**

Handsontable Skills is a plugin in the Claude marketplace that gives Claude skills for two pieces of software. The first is Handsontable DataGrid, a JavaScript data grid component with spreadsheet-like UX. The second is HyperFormula, a headless spreadsheet calculation engine that is open source and written in TypeScript. The listing sums the plugin up as "Claude skills for Handsontable DataGrid (JavaScript data grid component) and HyperFormula (headless spreadsheet calculation engine)". Each of the two products has its own skill inside the plugin, named `handsontable` and `hyperformula` respectively.